**Telling the two Claude Tag workspace identifiers apart**

Each Slack workspace object in the beta Claude Tag endpoints of the Claude API carries two identifiers, and the first characters show which is which. A value beginning with `slws_` is the object's `id`. A value beginning with `T`, like `T0123ABCD`, is the identifier Slack itself uses for the workspace. That second value sits inside the `slack` object, at `slack.workspace_id`.